A developer deciding how to give an agent a capability in Claude Managed Agents should first ask who will execute it. If the developer's application will handle the call, the capability is a custom tool. When it comes from a connected MCP server and Anthropic's orchestration layer runs it, the matching type is `mcp_toolset`. Ready-made file, bash and web capabilities belong to the prebuilt Claude Agent tools, `agent_toolset_20260401`. Those three categories make up the tool types of Managed Agents.